**Q: Honestly, letting an agent post to our Slack unsupervised makes me nervous. Once a Claude Managed Agents session starts, is it fully hands-off, or can I sign off on certain steps?**

You can keep a person in the loop with a permissions policy, which makes sensitive actions wait for a human. Here is how that looks in incident response. An agent has written an incident summary and is about to post it to Slack. Before the summary goes anywhere, the permissions policy fires and you see the draft on screen. You approve it, and then the message goes out. Until that approval, the action stays on hold.